A script that Claude runs in the Claude API's `code_execution` tool may stop for client tool output, continue, and stop again. For each stop the application sends a user message of `tool_result` blocks and returns the `id` found in the response's `container` field. No result block for the script appears until it has finished, however many rounds that takes. This exchange is how programmatic tool calling proceeds.